**Claude for Word: editing selected text**

Claude for Word, a Microsoft Word add-in generally available on Pro, Max, Team, and Enterprise plans, edits a passage that the user selects. The user highlights the text and states the change, for example "Tighten this paragraph and drop the passive voice." Claude changes only the selection and preserves the surrounding styles, numbering, and formatting. Any new text inherits the paragraph style, font, and numbering of the content around it.